**What the `skills` list restricts in the Claude Agent SDK**

The `skills` list, an option on `query()` in the Claude Agent SDK, hides unlisted skills from the model and makes the Skill tool reject them. Its reach ends there. The files of an unlisted skill stay on disk, and the Read and Bash tools can still get to them. Subagents aren't restricted by the list, and neither is dispatch by name, in which a prompt starting with `/<name>` runs a user-invocable skill.